A coding agent that read a file thirty turns ago, and finished reasoning about it long since, may still be carrying that output and that thinking in its context. When the aim is to prune such stale material without writing a summary of it, the Claude API offers a pattern that clears tool results and thinking blocks based on configurable thresholds. That pattern is context editing.